**IAM roles for Transcripts and Safety Cases**

The IAM roles for Transcripts and Safety Cases can fail on a customer-owned storage bucket while Anthropic's daily check still passes. When only these roles fail, Claude API organization webhooks (beta) might deliver neither `external_storage.failed` nor `external_storage.recovered`, and the bucket's `status.healthy` field in the Admin API might not change. This case needs a check of your own: watch for Transcripts and Safety Cases objects in the bucket.